**Sending the already-served version to a pinned plugin**

`POST /v1/organizations/plugins/{plugin_id}` in the Claude Enterprise Plugins API has a special case. It applies when the plugin is already pinned (held on a chosen version), no version is waiting for its content scan, and `served_version_id` names the version members already receive. The request then changes no field, records no event and does not check the version's scan. It still has one effect: it sets the pin through the API, a state that no field shows.